**No documented fields inside a paused deployment's error types**

Someone looking for fields inside the specific error of a paused deployment's failed run will find none documented for the beta Anthropic Terraform provider. In the schema documentation for `anthropic_beta_deployments`, the documented paths stop at the name of the error type, because the nested schema for each type lists no attributes. That holds for the types under `items.paused_reason.error.error`, including these three:

```
items.paused_reason.error.error.unknown_error
items.paused_reason.error.error.mcp_egress_blocked_error
items.paused_reason.error.error.agent_archived_error
```